A car rental company tidied up by archiving last quarter's sessions of its damage-report agent. Now the claims team wants photos and summaries from one of them. The developer's idea is to suspend the agent as a way to hold cleanup off until next week.

Suspending won't hold anything off. On a self-hosted Claude Managed Agents server, a pause doesn't protect the `/workspace` volumes of terminated, archived, and deleted sessions. Those volumes, which store each session's working files, can be lost at any time, whether or not the agent is paused.

If the volume still exists, the developer should copy from it now by mounting it read-only. Its name is `<project>-ws-<session-id>` on Docker Compose and `workspace-<sandbox-name>` on Kubernetes. For future cleanups, the files get copied before archiving, since archiving can't be undone.